When Claude's code execution tool is billed by time, two rules shape the execution time charged. First, execution time has a minimum of 5 minutes. Second, files included in the request are preloaded onto the container, so execution time is billed even if the tool is never called. Time billing applies to Claude API requests that use code execution without `web_search_20260209` (or later) or `web_fetch_20260209` (or later).